# Creating a vault credential in the Claude API (beta)

A vault holds credentials for Managed Agents, and the Claude API's beta vaults endpoints add one with a single call:

```http
POST /v1/vaults/{vault_id}/credentials
```

The path parameter `vault_id` names the vault that will contain the new credential. Three headers are optional on this request: `anthropic-version`, `anthropic-beta` and `anthropic-workspace-id`.

## The `auth` object

Only one top-level body field is required. It is `auth`, and its `type` selects one of three kinds of credential:

- `"mcp_oauth"` stores OAuth credentials for an MCP server.
- `"static_bearer"` stores a fixed bearer token for an MCP server.
- `"environment_variable"` stores a secret that is substituted into the agent's outbound requests.

The static bearer form has the fewest fields. Besides `type`, it takes `token` and `mcp_server_url`, both required. The token is the value sent to the MCP server, for instance an API key or a personal access token. It runs from 1 to 8192 characters and may not contain control characters.

## Labels

Two optional fields sit beside `auth`. A `display_name` gives people a readable label of at most 255 characters. The `metadata` map carries arbitrary string keys and values, capped at 16 pairs, with 64 characters per key and 512 per value.

```json
{
  "auth": {
    "type": "static_bearer",
    "token": "pat-example-token",
    "mcp_server_url": "https://mcp.example.com/mcp"
  },
  "display_name": "Issue tracker token",
  "metadata": { "team": "platform" }
}
```

This body stores a personal access token for the MCP server at `https://mcp.example.com/mcp` and tags it with the owning team.